# Runbook: an automatic control dropped from `passed` to `failed`

**Alert source.** A scheduled job reads the Compliance API's Security posture endpoint and compares each control's `rating` with the previous run. An automatic control, one that a check evaluates against a recommended value, has moved from `passed` to `failed`.

**Step 1: look for an attestation object that no longer counts.** An attestation is a person's saved verdict on the control. Once it is out of effect, the control receives the `status` and `rating` it would have had with none, but the object can stay in the response with a `state` other than `in_force` or `null`. Its presence does not make it count.

**Step 2: read `state`.**

- `setting_changed`: the check fails on a value different from the one whose risk was accepted, or the accepted risk had already been recorded as ended. On automatic controls, an attestation is out of effect while the check reads a value other than the one it was saved on.
- `review_due`: the end date has arrived.
- `check_passing`: the check passes, leaving no risk to accept, so this state does not explain a drop.

Only one reason is reported, in the order `check_passing`, `setting_changed`, `review_due`. An entry marked `setting_changed` may also be past its end date.

**Step 3: consider a hidden Failed verdict.** If `current_value` still looks right and `attestation` is `null`, someone may have attested Failed (`control_failed`). While in effect, it forces `status` and `rating` to `failed` on a passing automatic control, as it does on a manual one. On a check that already fails, the check's status is kept. The response never returns this attestation, in effect or not, since omitted kinds stay `null` after lapsing. The Activity Feed records it.